Cohort analysis, here meaning a look at participants according to when they enrolled, exposes a limitation in the Rio example from Claude Academy's Claude 101 course. Rio, a program director testing an AI on last quarter's data, asks it to examine results by enrollment timing. He learns that the AI needs enrollment dates in the data for this. Without them it tries to infer the dates, which he doesn't want, and he makes a note to cross-reference those results later.